**Pre-resize or rescale afterward: are they interchangeable for Claude coordinates?**

*Starting an OCR pipeline on the Claude API. Inputs are a mix of JPEGs and PDFs.*

Treat pre-resizing as the first choice. If you resize an image yourself before upload, it matches what Claude processes and the returned pixel coordinates need no conversion. Rescaling the coordinates afterward is the fallback for when that isn't possible, such as images from an upstream system you can't modify.

The fallback has a prerequisite: you must know the pixel dimensions of the image you uploaded, because the resized size is computed from them. PDF uploads fail that test, since their pages are rasterized server-side at dimensions you don't control. For your PDFs, rasterize the pages to images yourself and pre-resize those.